**Q: Which host wins in `ant` if my profile stores one URL, my environment has another, and I might pass a third on the command line?**

In general, the Claude Platform CLI lets you change the API host by passing `--base-url` or by setting `ANTHROPIC_BASE_URL`. A specific rule applies in the latest version of `ant` when you pass `--profile` and don't pipe in a key or token. Requests then ignore `ANTHROPIC_BASE_URL` and choose the host in this order:

1. `--base-url`, if you pass it.
2. The profile's `base_url` setting.
3. `https://api.anthropic.com`, if the profile has none.

So in your scenario with `--profile`, the command-line URL wins, the profile's URL is the fallback, and the environment variable plays no part.